The **Edit** form changes a self-managed seat tier, which is a tier that a Claude for government organization created itself. Go to **People > Tiers** and open the tier to find it. Changes to spend limits and allowed models take effect immediately for every user on the tier. If you lower a spend limit, a user who is already over the new limit is blocked on their next request until the limit resets.